`data` and `next_page` are the two top-level fields in the response of the Claude Admin API endpoint that lists Workload Identity Federation (WIF) federation rules. The `data` array holds one page of rules, each with fields such as `id` and `name`. The `next_page` value is a cursor, and sending it as the `page` query parameter on the next request retrieves the following page.

```json
{
  "data": [{ "id": "fdrl_...", "name": "gha-deploy", "...": "..." }],
  "next_page": "..."
}
```